**Where a Claude Tag gateway's bundle applies**

A gateway's access bundle decides where Claude Tag uses that gateway, which is a service you run between Claude and your internal systems. Claude reaches it only in the channels where the bundle applies, subject to the limits for channels with guests and for Slack Connect channels. A bundle created inside the **Connect a gateway** dialog starts out applying nowhere. It takes effect only after an admin chooses places for it.